An engineering manager at a payments company wants to know what each developer spends on Claude Code. So far the team has guessed by dividing the monthly total by headcount.

The Usage and Cost Analytics API, which is in beta, gives the actual split. Call its cost endpoint with these query parameters:

```text
products[]=claude_code&group_by[]=actor
```

The `products[]` filter limits results to Claude Code, and grouping by `actor` produces the per-user breakdown. If the manager wants cost by API key, the request groups by `api_key_id` in place of `actor`. This API is separate from the legacy Usage and Cost API and its `/v1/organizations/cost_report` endpoint.

A second option is the Claude Code Analytics API. It provides per-user estimated costs together with productivity metrics, which suits a manager who wants both side by side.